**I'm new to message threads on the Claude API. Is every setting locked once I start one, or can I raise the output limit for a single long answer?**

You can raise it. Message threads, a beta feature that lets you send only new messages each turn, sort request fields into three groups: create-only, fixed and free. Free fields may change from one turn to the next, and `max_tokens` is one of them. So are `stop_sequences`, `stream`, `metadata` and `service_tier`, plus other fields that the message threads documentation doesn't name.

As an example, you could create the thread with `max_tokens` at 1024 and no streaming, then stream a later turn with a higher limit. The locked ones are different: `system` and `tools` are sent at creation only, and fixed fields such as `model` must stay the same.